Engineers on Ravi's e-learning team have begun skimming past Claude's pull request (PR) findings. Too many are about naming, some point at auto-generated client code, and others repeat what the linter in CI already fails on.

Ravi is the tech lead, and the remedy is a monthly tuning of Claude's PR review setup. Once a month he rates findings so that the reviewer improves, and he caps the volume of Nits, the minor findings such as style and naming, in `REVIEW.md`, the review policy at the repo root. Generated paths and anything CI already enforces are excluded. In the file, that can read:

```markdown
## Cap the nits
Report at most five nits per review; summarize the rest as a count.
## Do not report
Generated files under src/gen/ and anything CI already enforces.
```

His ratings are logged in the PR history along with findings, fixes and approvals.